**Console sign-in for self-hosted Claude Managed Agents**

Console sign-in on a self-hosted Claude Managed Agents server is something that you set up yourself. The console runs on your server, and it is where you click **Run check** to start a risk detection check immediately instead of waiting for the daily one. Risk detection is the feature that has Claude review agent sessions for risky behavior. Instructions for configuring sign-in are in the guide *Use the console on your server*.